**Our training team keeps asking who has taken Anthropic's Claude courses. Is that data reachable from our own tools?**

*I run internal systems and know nothing about how Anthropic tracks this.*

Yes, if you're a Claude Enterprise organization without HIPAA readiness enabled. The courses are on Claude Academy (academy.claude.com), Anthropic's site of courses on using Claude. The unit of data is the *enrollment*, which is one member's record in one course, so a person who takes three courses has three enrollments.

The Admin API lists your organization's enrollments. Your own systems can read that list and show who took which course and who completed it. You call it with an Enterprise Admin API key that has the `read:academy` scope.